**I administer our organization's Claude account. Can I stop developers from sending PDFs as links, and what happens to their code if I do?**

You can. An organization admin can turn off PDFs by URL in the Claude Console. Once that's off, any request that references a PDF by URL fails with the error code `organization_media_urls_disabled`.

Your developers can still send PDFs to Claude by the other two routes. They can encode the file as base64 data inside the request's `document` block, or upload it with the Files API and reference it by `file_id`. Tell them before you flip the setting so they can move URL-based calls to one of those sources.